**Q: What does `accumulateManagedAgentsEvent` do, and why doesn't the text flicker when the final message shows up?**

`accumulateManagedAgentsEvent` is an Anthropic SDK helper for Claude Managed Agents streams, and the road trip planner quickstart runs it in the browser. It takes the preview events, `event_start` and `event_delta`, and folds them into one `agent.message` snapshot that grows as text arrives. Those previews are speculative. When the buffered event, the entry in the session's event log, arrives with the same id, it retires the snapshot and takes its place. Since the preview and the buffered event share an id, the rendered part of the chat does not jump at the handover.